**Controlling the exit status of `claude -p` from a mod command**

A shell that runs `claude -p "/standup"` receives an exit code, and the Claude Code mod that owns `/standup` can choose it, anywhere from 0 to 255 as an integer. For this to work, the prompt contains the command and nothing else, the mod's `command.run` hook does not call `next`, and the run is not started with `--output-format stream-json`, under which the value is ignored. The hook reports the number in a returned field named `exitCode`. In JavaScript:

```javascript
on('command.run', { command: 'standup' }, async ($, e) => {
  return { text: 'Nothing to summarize', exitCode: 2 }
})
```